# Troubleshooting: Claude Code still prompts after a skill allow rule was added

**Symptom.** A permission rule was meant to approve a skill, yet approval prompts keep appearing.

**Background.** Claude Code compares an `allow` rule with just two things: the skill's own name and the name in Claude's invocation.

**Cause 1: the rule doesn't use the synced skill's name.** For a skill synced from claude.ai, copy the name displayed in its `Use skill` prompt. These examples use the reserved `anthropic-skills` namespace:

| Allow rule | Result |
| :- | :- |
| `Skill(anthropic-skills:pdf)` | Approves the synced `pdf` skill |
| `Skill(anthropic-skills *)` | Approves every synced skill in that namespace |
| `Skill(anthropic *)` | Doesn't cover `anthropic-skills:pdf` |

The last rule fails because a prefix outside the namespace never matches the names inside it.

**Cause 2: the skill comes from an MCP server.** No `allow` rule written for the skill's name can skip its prompt. Set a rule for the MCP server that provides it.

**Cause 3: the prompt concerns a tool, not the skill.** Invoking a skill that defines the `allowed-tools` frontmatter field gives Claude temporary use of those tools without per-use approval, but the grant ends at that list. All other tools follow the baseline approval behavior of your permission settings. MCP skills are again a special case, because Claude Code disregards `allowed-tools` in a skill from an MCP server.

**Related surprise.** Adding allow rules such as `Skill(commit)` doesn't restrict Claude to those skills. Blocking takes a deny rule, for example `Skill(deploy *)`.